A product manager, Oskar, has to explain to stakeholders what happens between an employee typing a question and the assistant answering from a company document. His slide shows Claude reaching into the tool server by itself, and an engineer has flagged it as wrong.

In an application with a Model Context Protocol (MCP) client, the component that talks to the MCP server, the application's code runs the tool. The flow has five steps:

1. The code uses the MCP client to get the available tools.
2. Those tools go to Claude along with the user's question.
3. Claude decides to use a tool.
4. The code uses the MCP client to execute that tool.
5. The result is sent back to Claude, which then responds to the user.

In the Python client from the Claude Academy course "Building with the Claude API", step 1 is `list_tools()` and step 4 is `call_tool()`.